**I thought Claude Desktop blocked every script and executable from remote downloads. A colleague just downloaded a `.sh` file, so what's actually refused?**

The block is narrower than that. Whether `remoteFileDownloads` is `limited` or `all`, Claude Desktop refuses a fixed list of file types that an operating system can run or act on when opened, with `.exe` and `.jar` as examples. It judges by the file's extension. Scripts such as `.py` and `.sh` aren't on that list, so your colleague's download wasn't refused by type.

A separate group of scripts, such as `.js`, `.ps1`, and `.bat`, can be downloaded only when the key is `all`, and only in Claude Desktop 19.28495.1 or later.